# Questions and answers on MCP Sampling messages and stop reasons

Sampling lets a Model Context Protocol (MCP) server obtain model output through its client. It is deprecated as of protocol version `2026-07-28`, stays in the specification for at least twelve months after that revision's release before becoming eligible for removal, and SHOULD NOT be adopted by new implementations.

**Which roles can a message have?**
Only `"user"` or `"assistant"`. Every message MUST include `role` and `content`, and `content` may be one block or an array of them.

**How is an image or audio clip sent?**
As a block with base64-encoded `data` and a `mimeType`. Text blocks use a `text` field instead. This message combines all three:

```json
{
  "role": "user",
  "content": [
    { "type": "text", "text": "The message content" },
    { "type": "image", "data": "base64-encoded-image-data", "mimeType": "image/jpeg" },
    { "type": "audio", "data": "base64-encoded-audio-data", "mimeType": "audio/wav" }
  ]
}
```

**What can `stopReason` say?**
Four values are defined. `"endTurn"` means the participant yields the conversation, `"stopSequence"` means generation met one of the requested `stopSequences`, `"maxTokens"` means the token limit was reached, and `"toolUse"` means the model wants to use one or more tools.

**Is that list complete?**
No. Implementations MAY return arbitrary values of their own, so code should tolerate unfamiliar ones.

**Why did generation continue past a stop sequence?**
The client MAY modify or ignore `stopSequences`, for example when its model doesn't support the parameter. The same freedom covers `temperature` and `metadata`.

**What do those two do?**
`temperature` controls randomness, from more stable at lower values to more random at higher ones, within a range set by the model provider. `metadata` passes additional provider-specific parameters.